A timestamp inserted into a system prompt looks harmless, as does a tool moved to a different position or a revised earlier message. Any of these, however, alters the opening bytes of a Claude API request and can discard the benefit of reuse without warning. The feature affected is prompt caching, whose large latency and cost savings apply only when a prompt starts with exactly the same bytes as a recent request did.